**`subscriptions/listen` in MCP 2026-07-28**

`subscriptions/listen` is the JSON-RPC request that a Model Context Protocol (MCP) client sends to receive change notifications, namely list changes and resource updates. The reply is a long-lived stream of the notification types that the client requested. In specification revision 2026-07-28, this request is the basis of the message pattern called Subscribe and Notify.